**Q: Hi! I'm scoping a Zoom integration and keep seeing "shared spaces" in Team Chat. How much of that is reachable through the API, roughly?**

The Shared Spaces tag of the Zoom Team Chat API has 13 operations, according to the Team Chat reference in the partner-built Zoom plugin for Claude (repository anthropics/knowledge-work-plugins). All 13 live under `/chat/spaces`. Five handle the spaces themselves: list, create, get, update settings and delete. The other eight cover the parts of a space. Two promote and demote admins, two list and move channels, three list, add and remove members, and one transfers ownership. For scale, the same reference counts 107 endpoint operations across 16 tags for Team Chat as a whole.